**`external_key_id` on Claude Platform on AWS**

On Claude Platform on AWS, `external_key_id`, the Workspace field that selects a customer-managed encryption key (CMEK), takes the key's ARN as its value for an AWS KMS key. The organization's own key must be a single-Region key located in the same Region as the Workspace. Account placement matters too: a key outside the Workspace's AWS account can be attached only by updating an active Workspace. As on other platforms, the field requires CMEK to be enabled for the organization and is write-once.